**After the numbered line, with 0 for the start**

New text that Claude adds by line number goes after the line it names. A value of 5 puts the addition following line 5, and 0 puts it at the beginning of the file, as with this module docstring:

```json
{
  "command": "insert",
  "path": "primes.py",
  "insert_line": 0,
  "insert_text": "\"\"\"Module for working with prime numbers.\"\"\"\n"
}
```

The number is `insert_line`, the content is `insert_text`, and the file is `path`. Together they form the `insert` command of the Claude Messages API text editor tool, `str_replace_based_edit_tool`.